Can a harness resend only some of the `thinking` blocks from earlier turns on Claude Opus 5.5? Yes, provided the omissions are at the ends. From five blocks numbered 1 to 5, keeping 3-5, 1-2 or 2-4 is fine. Keeping 1, 2, 4 and 5 leaves a hole, and block 4, the one following the gap, fails; a reorder fails too. The Claude API's preserved-thinking check expresses this as a requirement that kept blocks be a contiguous window of the original sequence.